Step 5 of `/code-review`, the command of Anthropic's code-review plugin (anthropics/claude-plugins-official), launches parallel subagents to validate each issue found by bug agents 3 and 4. Every validator receives the PR title, the PR description and a description of the issue, and must confirm with high confidence that the issue is real. Opus subagents handle bugs and logic issues. Sonnet agents handle violations of CLAUDE.md guideline files, checking that the rule is scoped to the file and actually violated. Step 6 filters out whatever was not validated.